**My source GIFs for a claude-desktop-buddy character are all different sizes. What dimensions should I aim for, and is there a shortcut?**

GIFs for claude-desktop-buddy characters are 96px wide, and a height of up to about 140px stays on the 135×240 portrait screen. Crop tight to the character, because transparent margins waste screen space and shrink the sprite.

The shortcut is `tools/prep_character.py` in the anthropics/claude-desktop-buddy repository, which handles the resize. Feed it source GIFs at any sizes and it produces a 96px-wide set in which the character is the same scale in every state, such as sleep, idle and busy.